`cleanup-checklist.md` is the file that holds the field checks for the cleanup path of crm-autopilot, a skill in Anthropic's Small Business plugin. The skill's stale-deal example applies every one of those checks to a single HubSpot deal. The resulting review has seven numbered items, in this order: last activity date, next-step field, deal stage, close date, amount, associated contacts, and notes hygiene.